**Questions about long-running Claude Code sessions**

*Can I check on things while Claude is still answering?*
Yes, with certain commands. `/status`, `/tasks` and `/usage` are among those that Claude Code runs immediately, leaving the response uninterrupted. In fullscreen rendering, dialogs such as `/theme` and `/help` open straight away too; before v2.1.234 they were held until the turn finished. A command outside these exceptions goes into a queue and runs after the current turn.

*What does `/tasks` show?*
It lists the background work belonging to the current session. Subagents, to which Claude delegates side tasks, are listed even once they have finished.

*The conversation has become very long. What are my options?*
`/context` reveals what is filling the context window. `/compact` then frees space by summarizing the conversation.

*I have an unrelated question. Will it add to the history?*
Not if you ask it with `/btw`, which is for side questions that shouldn't join the conversation history.

*I need this terminal for something else.*
Run `/background`. The whole session detaches and carries on as a background agent, and the terminal is free again.

*I have to leave my desk. Can I continue elsewhere?*
`/remote-control` lets you continue the local session from another device. It is easy to confuse with `/teleport`, which handles a different case: bringing a cloud session into the terminal you are using.